Two teammates on a mobile game's quest-writing tool share a setup script. It reads an agent definition from a file that sets the model, and it also passes the model on the command line as an override. They run different versions of the command-line tool and aren't sure which setting applies.

Anthropic's `ant` CLI for the Claude API merges stdin bodies with flags, and a flag wins for top-level scalar and array fields. Object fields are different: which side wins can depend on the `ant` version. An object such as `model` on `beta:agents create` (the beta Managed Agents command) should be set in the body or in flags, never in both.

To use the flag, they remove `model` from `quest.yaml` and run:

```sh
ant beta:agents create --model '{id: claude-opus-5-6}' < quest.yaml
```

Alternatively, they keep `model` in the file and drop `--model`.